**Q: Which legal document covers my Claude Code data? I use an API account at work and an Ultra plan at home.**

Your two accounts fall under different terms. Anthropic's Commercial Terms of Service (anthropic.com/legal/commercial-terms) apply to Team, Enterprise, and API users, so they cover your work usage. The Consumer Terms (anthropic.com/legal/consumer-terms) apply to Free, Pro, Max, and Ultra users, which covers your home account. Read either one alongside the Privacy Policy (anthropic.com/legal/privacy) for full details.

The split matters in practice. Standard retention for commercial users is 30 days, while consumer retention is 5 years if you allow data use for model improvement and 30 days if you don't. Anthropic's Privacy Center at privacy.anthropic.com explains more about retention practices.